**Q: I signed out of Claude in Word on my Mac. That logs me out everywhere and wipes every token, doesn't it?**

It does not. Signing out of Claude for M365 deletes both copies of the sign-in (the browser copy and any copy in Office-provided storage) and the connector tokens, but only from the storage the add-in is using. Other Claude task panes sharing that storage sign out too.

On macOS each Office app has its own storage, and on Windows two Office apps can have separate storage. An app with its own storage keeps its sign-in and connector tokens until you sign out there as well, so repeat it in each app. Signing out also does not delete the tokens that Microsoft's sign-in library keeps.